**What you can leave alone when upgrading to Claude API version `2026-10-21`**

Two SDK changes in this upgrade sound sweeping: single-member enums disappear, and `MessageParam` splits by role. Several kinds of code pass through both without edits, each with a boundary worth knowing.

**The JSON for one-value fields.** The C#, Go, Java, PHP, and Ruby SDKs turn each required field with a single possible value into a constant and delete its enum type. What the SDK sends and reads as JSON does not change. The boundary is source code, since anything that names a deleted enum type has to be updated.

**Scripts that add session resources.** In v2 of the `ant` CLI, `ant beta:sessions:resources add` sends `file` as the type without being told, because no other value is allowed there. `--type` is therefore optional. Scripts that spell out `--type file` keep working.

**Ruby messages written as hashes.** Ruby SDK v2 redefines `Anthropic::MessageParam` as a union of `Anthropic::UserMessageParam`, `Anthropic::AssistantMessageParam`, and `Anthropic::SystemMessageParam`, and `Anthropic::Beta::BetaMessageParam` likewise unites three classes. A message like this one stays valid:

```ruby
{ role: :user, content: "Hello, Claude" }
```

The boundary is code that builds or inspects message instances, which does need review.

**Ruby `Role` enum modules.** They remain in v2. Neighbouring constants did move, however. `BetaMessageParam::ClearAt` is gone, replaced by `Anthropic::Beta::BetaSystemMessageParam::ClearAt`. The content constant for a system message is `Anthropic::SystemMessageParam::Content`, and its beta counterpart is `Anthropic::Beta::BetaSystemMessageParam::Content`.